**Self-hosted Claude Managed Agents on Compose: which port, is it TLS, and can other machines hit it?**

The port is 8400, and the traffic is plain HTTP, not TLS. By default, the Docker Compose stack publishes that port only on the Docker host's loopback address, `127.0.0.1`, so you reach the server from the host itself at `http://127.0.0.1:8400`.

Don't treat the loopback binding as a guarantee on every Docker version. Under some Docker Engine releases before 28.3.3, machines on the host's local network can reach port 8400 too. The setup calls for the latest version of Docker Engine, so check what you have installed before you start. The Compose stack is meant for development only.